`refuted-` and `unresolved-` are patch file names assigned after adversarial validation by a clean agent in Stage 1 (Default Attack Surface Reduction) of the Claude Security plugin's attack-surface-analysis skill. A gate whose zero-behavior-change claim is refuted is dropped or reworked. Either way its patch gets a `refuted-` name, and the report names it as not to be applied. A reworked gate is a new patch file whose claim goes to a fresh clean agent. A gate left unresolved ships with an `unresolved-` name and is counted nowhere. Only confirmed candidates enter the report and counts, with refuted and unresolved items recorded separately.